A university tutoring center's coordinator has a wish list for its Zoom automation: update the calendar, show which sessions are live, record who came, save recordings and greet new tutors. He isn't sure which signal should drive each task.

The event-handling example in the Zoom plugin's WebSockets reference pairs events with nearly the same actions. The plugin is a partner-built Claude plugin in Anthropic's knowledge-work-plugins repository. In that example:

- `meeting.created` notifies a calendar service.
- `meeting.started` sets the meeting status to `'in_progress'`.
- `meeting.ended` sets it to `'completed'` and calculates attendance.
- `meeting.participant_joined` tracks attendance.
- `recording.completed` downloads `payload.object.recording_files`.
- `user.created` sends a welcome email.

The end-of-meeting handler reads:

```javascript
'meeting.ended': (payload) => {
  console.log(`Meeting ended: ${payload.object.uuid}`);
  updateMeetingStatus(payload.object.id, 'completed');
  calculateAttendance(payload.object);
},
```

These are sample actions that he can match to his own list.